**We want to start using recheck presets in our redocly.yaml, but I'm unsure which ones to pick or how strict to make them. Does the Redocly plugin for Claude have something for that?**

That job belongs to the `recheck-config` skill in the Redocly plugin. It is meant for creating or tuning the `recheck` block and the `recheck/*` presets in a project's `redocly.yaml` file. The skill covers choosing presets, which answers the question of which ones to pick. On strictness, it sets severities from measured counts. It also handles adding exceptions, adopting a baseline and validating. Running the check on Markdown files that were just edited is the work of a different skill in the plugin, `recheck-lint`.